**Q: My Amplitude credential in Claude Tag already shows an `/api/` prefix. Does that make it read-only out of the box?**

It does not. The `/api/` path prefix is set when the API key credential is created. It covers Amplitude's REST APIs and keeps the key pair off the rest of `amplitude.com`, but it places no limit on HTTP methods. An admin has to add the method restriction by hand:

1. On the page of the bundle that holds the connector, open the menu on the Amplitude row under **What's in it** and click **Edit**.
2. In the **Edit connection** dialog, clear **All methods** under **Methods**.
3. Select `GET`.
4. Click **Save**.

After that, the Amplitude key pair authenticates only read requests under `/api/`.